**Can I get the new tag value from `claude_project_tags_updated`?**

*I want to log "cost code changed to X" straight from the feed.*

The activity alone can't give you that. `claude_project_tags_updated`, in the Activity Feed of Claude's Compliance API, lists only the IDs of the tag keys that changed. It never includes a key's text or a value. Read current values from the `tags` object in Get project details. For a key's text, get the tag key by its ID with an Enterprise Admin API key that has the `read:project_tags` scope.

The activity is still the right signal for following tag changes on a Claude Enterprise project. A tag change might leave the project's `updated_at` untouched, so watching that timestamp can miss it.